**Checking Claude Tag Bundles from a terminal**

To fetch an organization's Claude Tag Bundles from a shell, put the API key in `ANTHROPIC_API_KEY` and send it as a Bearer token in the `Authorization` header:

```bash
curl https://api.anthropic.com/v1/organizations/claude_tag/bundles \
    -H 'anthropic-version: 2026-10-21' \
    -H 'anthropic-beta: experimental-claude-tag-2026-10-21' \
    -H "Authorization: Bearer $ANTHROPIC_API_KEY"
```

No query parameters are set here, so the default page size of 20 applies. The GET request invokes List Bundles, a method of the Claude API's beta organization endpoints for Claude Tag.